Looking through the latest Domino's menu, changing a meal to taste, unlocking offers and then ordering are the steps that one Claude marketplace listing says a user can carry out from a chat. In its words, users can "Browse the latest menu, customise your meal how you like it, unlock exciting offers, and order with ease". That claim belongs to the listing for Domino's India, an India-only ordering plugin for Claude.